Counsel at a software company negotiates customer subscriptions in the morning and supplier contracts in the afternoon. The terms she offers customers differ from those she accepts from suppliers, and she doubts a single list of positions could serve both.

The practice profile in Anthropic's commercial-legal plugin (claude-for-legal repository) splits its playbook, the team's record of negotiating positions, into two parts. Sales-side means the company sells its products or services, is the vendor, and usually uses its own paper. Purchasing-side means the company buys from third-party vendors or suppliers, is the customer, and usually works from the counterparty's paper. The profile gives the reason for the split: "The answer changes every playbook position."

An active-side line records sales, purchasing or both. Because she does both kinds of deal, hers reads:

```markdown
**Active side:** both
```